**Listing memories gave me `content: null`, so I assume I have to pass `view=full` when I retrieve one too. Right?**

No, the default differs by operation. On the Claude API's beta memory endpoints, the `view` query parameter, which controls whether `content` is included, defaults to `full` on retrieve operations and to `basic` on list, create, and update operations. Your list call returned `null` because it fell back to `basic`. A plain call to Retrieve a Memory (`GET /v1/memory_stores/{memory_store_id}/memories/{memory_id}`) returns the memory's text with no `view` parameter at all. You need `view=full` when you want content from a list, create, or update response, and `view=basic` when you want a retrieve without it.